Ingrid handles support for an online auction house that has just added live video previews of its lots. A collector writes in to ask whether his older browser is good enough, and Ingrid wants a firm list for the help page.

The previews run on the Zoom Video SDK UI Toolkit, a prebuilt video interface for the web. According to the Zoom plugin's `ui-toolkit/web` skill, the toolkit supports these browser versions:

| Browser | Version |
|---|---|
| Chrome | 78+ |
| Firefox | 76+ |
| Safari | 14.1+ |
| Edge | 79+ |

The same skill names a modern browser with WebRTC support as a prerequisite. The collector reports Safari 13, which is below the 14.1 minimum. Ingrid suggests that he move to Safari 14.1 or later, or switch to Chrome 78, Firefox 76 or Edge 79 or any later version of those.